Imagine that the DNS lookup for a collector's hostname fails while the Claude API is delivering OpenTelemetry spans to it. The API comes back to that delivery later, though only a limited number of times. It treats a timeout, a failed connection, a TLS failure, an invalid address and a `408`, `429` or `5xx` response the same way. Those cases make up the whole retry rule for span deliveries, and other failures aren't retried.